**New windows failing on a Mac after an IT install of Claude Desktop**

A Mac user may find that the open Claude Desktop window keeps working while new windows and some features fail. In a third-party (3P) deployment, this can follow an install of a newer version that the organization made with its own tools while the app was running. Avoid it by timing the install for when Claude Desktop is closed. If that isn't possible, ask people to restart soon after the install, either by quitting and reopening the app or by clicking **Relaunch to update** in the sidebar where it shows.